**TTL of the automatic caching breakpoint**

The top-level `cache_control` field, which enables automatic caching on the Claude API where the model and platform support it, creates a cache entry with a 5-minute TTL (time to live) by default. The same field accepts `ttl: "1h"`, which gives the automatically placed breakpoint the 1-hour TTL. A request that omits `ttl` stays on 5 minutes.

```json
{
  "cache_control": {"type": "ephemeral", "ttl": "1h"},
  "messages": [
    {"role": "user", "content": "Continue the review."}
  ]
}
```